**`platform.claude.com/data-controls/compliance` gives me "page not found" in Claude Console. Bad link?**

The address is correct: it is the Compliance page in Claude Console. A page-not-found error there tells you that the Claude Console organization you are viewing is not eligible to enable the Compliance API through self-service.

A second symptom means the same thing. If the page loads but has no **Compliance API** section, the organization is likewise ineligible for self-service enablement. In an eligible standalone Claude Console organization, the page opens with that section present, and an organization admin can enable the Compliance API. This makes the page a quick eligibility check before you plan Activity Feed tests around a particular organization.